`_state.json` and the eval runner's `grade` output are where render problems in the claude-api skill's `report.html` get fixed. The report is generated from an eval's data, so a fault such as dashes in metric columns or a cryptic metric name is corrected in those inputs. Afterwards the report builder runs again, with `$B` set to `build-report.mjs` or `build-report-lite.mjs`:

```bash
node "$B" .claude/hillclimb/<flow>/
```